**Retrying, enabling, and disabling MCP servers in Claude Code**

When several MCP servers in a Claude Code session have failed or are waiting for authentication, one line retries all of them: `/mcp reconnect all`. The same pattern, `/mcp (reconnect|enable|disable) (<server>|all)`, acts on a single named server or on every server and skips the interactive list. To browse connections and handle OAuth authentication in that list, run `/mcp` alone. A non-interactive run with `-p` gets server status as a text summary from the bare command instead.